**Mapping competitors in a disease area and what their trials measure**

An analyst at a pharmaceutical or biotech company may need both a list of firms active in a therapeutic area and a view of the endpoints, or outcome measures, in those firms' studies. These two needs do not require separate requests to Claude. For Parkinson's disease, a single message covers both: "What companies are developing drugs for Parkinson's disease? Analyze their trial endpoints". Claude answers it from the NIH/NLM clinical trial registry once the ClinicalTrials.gov connector is set up, and the request belongs to that connector's Competitive Intelligence & Pipeline Analysis use case.